An error response does not always mean that nothing changed. When a Claude Enterprise organization deletes a project with many sessions in the new projects experience, a 429 or a 503 carrying no error code may follow the removal of part of its sessions, and that removal is not undone. Anything worth keeping should be exported beforehand. This partial-delete behavior belongs to the Compliance API's Delete project endpoint, where finishing the job can take more than one call.